A `hostPattern` regex that doesn't compile can't be enforced, so when one appears in an organization's managed allowlist of marketplace sources, Claude Code v2.1.277 or later removes that entry and keeps enforcing the valid ones. That allowlist is the managed setting `strictKnownMarketplaces`, and any other invalid entry in it gets the same treatment. If the value as a whole is broken, Claude Code admits no marketplace source at all until someone repairs it. Before v2.1.277, one bad entry or a bad value made Claude Code discard the key completely.